**I'm writing a thin HTTP client for Managed Agents environments. I expect `PUT` or `PATCH` for updates. What are the basic routes?**

Updates use `POST` on the environment's own URL. For Claude Managed Agents (beta), these routes create, list, read and update environments:

```
POST /v1/environments                   CreateEnvironment
GET  /v1/environments                   ListEnvironments
GET  /v1/environments/{environment_id}  GetEnvironment
POST /v1/environments/{environment_id}  UpdateEnvironment
```

A `POST` to the collection makes a new environment, while a `POST` with an `environment_id` changes an existing one. `GET` follows the same split: the collection lists environments and the ID path returns one environment's details. Your client must send an API key, an `anthropic-version` header and `anthropic-beta: managed-agents-2026-04-01`. In the Python and TypeScript SDKs these are `create`, `list`, `retrieve` and `update` on `client.beta.environments`.